**Q: Does a workspace stay in Enterprise Frontier Safeguards if it quits sending Sealed Safety Data to our own S3 bucket?**

No. Once a workspace stops sending Sealed Safety Data to your customer-owned Amazon S3 bucket, it leaves Enterprise Frontier Safeguards (EFS), which is in beta.

In the Claude Console, you make that change on the workspace's **Data retention** page: pick any card except **Enterprise Frontier Safeguards**, then save. Look at what the new card does before you commit. The **Anthropic managed** card, by default, switches Anthropic Human Review back on.

If your goal is a different bucket with the workspace still in EFS, don't switch cards. Select the new bucket under **Sealed Safety Data storage**.